**Did Tome plan to go beyond account research with Claude?**

Yes. In Anthropic's customer case study, Tome saw an opportunity to close the loop between research, strategy and execution. The company envisioned starting with deep research capabilities powered by Claude and then expanding to help sales teams through the entire journey. That journey runs from identifying opportunities to creating compelling presentations and understanding prospect engagement. The case study presents this as Tome's vision for the future, and quotes Ves Stoyanov, Head of AI at Tome: "We strongly believe that AI isn't a moment, it's the future."